**Q: New admin here. A Compliance API settings activity for our Claude organization lists `connector_requests_opted_in` with `previous_value` null. Is that null a bug?**

It isn't. The entry belongs to the `updates` array of a `ClaudeOrganizationSettingsUpdated` activity returned by `GET /v1/compliance/activities`. The type `connector_requests_opted_in` records a change to your organization's opt-in to connector requests, the feature that lets members ask the organization's owners to add a connector.

For this type, a null `previous_value` means the organization had never opted in or out before the change. A first opt-in therefore reads:

```json
{
  "type": "connector_requests_opted_in",
  "previous_value": null,
  "current_value": true
}
```

The "Let members request connectors" switch sets this opt-in the first time it is turned on. Later flips of that switch are recorded as `disabled_admin_request_types` changes instead.